The choice of what to do after a trademark triage is left to the lawyer, who picks from a decision tree placed at the end of the output. Its options are tailored to the triage's findings, beginning from five defaults (draft the X, escalate, get more facts, watch and wait, something else) that serve as a starting point without locking Claude in. The tree follows `## Outputs` in the plugin's CLAUDE.md, and the instruction to end this way comes from the `clearance` skill in the ip-legal plugin of Anthropic's claude-for-legal repository.